Five breakdown columns already fill the spending report for a freight-quoting product in a Claude Console organization. The controller now wants charges separated by kind, and the developer is deciding which column to drop.

None has to go. In the Usage and Cost Analytics API (beta), `group_by[]` takes up to five dimensions, but `cost_type` and `token_type` aren't counted among them. `cost_type` turns each row into one row for every cost type, and `token_type` divides token cost into one row for every token type. Both exist only on `GET /v1/organizations/analytics/cost`; the usage endpoint doesn't have them. This Python request lists seven entries and stays within the limit:

```python
import anthropic

client = anthropic.Anthropic()

rows = client.beta.organization.analytics.cost.list(
    starting_at="2026-09-01T00:00:00Z",
    ending_at="2026-10-01T00:00:00Z",
    group_by=[
        "model", "actor", "api_key_id", "service_tier", "agent_id",
        "cost_type", "token_type",
    ],
)
```

Using either extra dimension makes `requests` `null` on every row.